Would a plugin marketplace kept on GitHub synchronize into claude.ai? Provided the repository is public, the Claude API can answer that question while leaving the marketplace unconnected and unstored. The check is made with a POST request to the `validate_repository` path:

```
POST /v1/organizations/plugin_marketplaces/validate_repository
```

The Claude API reference lists this check among its beta organization endpoints as Validate Plugin Marketplace Repository.